**Claude made my widget in a chat. How do I get it onto the Home Screen?**

On an iPhone or iPad (iOS 26.4 or iPadOS 26.4 or later, latest Claude app), follow these steps:

1. Open the Claude app once so the device gets the widget.
2. Touch and hold the Home Screen and tap "Edit."
3. Tap "Add Widget."
4. Choose Claude and swipe to Widgets in the size you want.
5. Tap "Add Widget," which opens a sheet.
6. Tap "Choose," then tap your widget.
7. Tap outside the sheet to close it.

Custom Claude widgets are in beta on the Pro, Max, and Ultra plans.